Turning Claude's inline literature map into an artifact keeps the map live across the course of a review. The map is the diagram of argument clusters and tension lines that Claude draws from a set of papers. Once it is an artifact, a researcher can add a new paper later, next week for example, and have the map redrawn without re-uploading the papers already in it.